**No titles in Claude's reasoning blocks on my non-streaming call. What did I miss?** *I set `display` to `"titles"`.*

Streaming. With `thinking.display` set to `"titles"`, a reasoning block holds thinking titles if you stream the Messages API response. Even then the count is zero or more, so a streamed reasoning block with no title is valid. Progress update blocks, the other kind of thinking block, hold at most one title.

```json
{"thinking": {"type": "adaptive", "display": "titles"}}
```

Check the opt-in as well: this value is in beta and needs the header `thinking-display-titles-2026-12-01`. It goes with the `"adaptive"` and `"enabled"` thinking types only, and `display` returns a 400 error with `"disabled"` or `"between_tools"`.